**Asked by a platform engineer:** We're adding a verifier after our Claude Sonnet 5 bug finder. I figured the finder's prompt could stay untouched since the new stage is purely downstream. Right?

**Answer:** Update the finder's prompt too. When a code-review harness has a separate stage for verification, deduplication, or ranking, tell Claude Sonnet 5 explicitly that its job at the finding stage is coverage rather than filtering. Otherwise, leftover wording such as "be conservative" might lead it to drop findings before your verifier ever sees them. The recommended language puts it this way:

```text
Your goal here is coverage: it is better to surface a finding that later gets filtered out than to silently drop a real bug.
```

Also ask for confidence and estimated severity per finding so that the later stage can rank them.